Six years, a custom finite period, or 30 days: one of these three decides how long Anthropic holds a Claude Enterprise conversation that ran on a user's machine. Thirty days applies where HIPAA readiness is enabled. The organization's own conversation retention period applies when it has been set to a finite length, and six years is the default otherwise. These are the retention rules for local sessions in the Compliance API. Its remote sessions differ in having no default period at all, although Anthropic holds them as well.